Hannah, a paralegal, heard from a colleague about a routine that sorts the morning inbox and answers questions about past reviews with citations. The colleague runs it in Claude Cowork, but Hannah can't find Cowork anywhere in her Claude app and wonders whether the routine is closed to her.

It isn't. Anyone who doesn't see Cowork can start a new conversation in Claude and follow the same steps. Hannah adds the Legal plugin, which includes the `/brief` skill, and connects her tools. She schedules a morning brief in daily mode, runs `/brief` on individual questions to get cited answers, and reads the source line before relying on a finding. Finally she uses connectors to her messaging and task-tracking tools to draft the reply and close the request.